In programmatic tool calling, the results you return for tool calls made by Claude's code go to the running script in the code execution container. These intermediate results are not loaded into Claude's context window. What Claude receives is the final output, delivered once all code execution completes. The Claude API offers this behavior with the code execution tool at `code_execution_20260120` or later.